Calculating a sample size for an endpoint such as "Mean reduction in systolic blood pressure at 6 months" requires an expected mean difference between groups (the effect size), an expected standard deviation and a choice of study design. To obtain these, Claude is told to show figures from similar trials, such as "Standard deviation typically 15 mmHg", and have the user confirm them or supply others. This is how Step 4 of Anthropic's clinical-trial-protocol skill, in the anthropics/healthcare repository, handles a continuous primary endpoint.